**Q: My account already belongs to our company's organization and I signed in earlier, so Claude Code setup shouldn't prompt me. It did anyway. Our admin mentioned an org restriction. Is this a bug?**

It is expected behavior. An administrator can set `forceLoginOrgUUID` in Claude Code managed settings to require that claude.ai logins come from specific organizations. With that setting in place, the first-launch login prompt appears whether or not your account belongs to one of those organizations, so being a member doesn't skip it. Log in at the prompt with an account in a required organization. Anyone who doesn't have such an account needs to ask the administrator to add them.